**Why does the archive snippet for Claude Managed Agents end in `.orElseThrow()`? Newish to Java, and I wasn't sure whether to drop it.**

Keep it, or some other unwrapping step. On the object returned by `client.beta().agents().archive(...)`, the Java SDK's `archivedAt()` gives you an optional, which is a wrapper that may or may not hold a value. The archive time is inside that wrapper.

```java
var archived = client.beta().agents().archive(agent.id());
var archiveTime = archived.archivedAt().orElseThrow();
System.out.println("Archived at: " + archiveTime);
```

`orElseThrow()` returns the contained value and raises an exception if there is none. Remove it and you are holding the wrapper itself. Archiving is a beta call that takes the agent's ID.